Priya is writing her own reader for streamed replies in a small Go service, with no helper library, and she wants a switch statement that covers every kind of event that can arrive.

A streamed response from the beta Claude Messages API (`POST /v1/messages`) uses six event types, each named in the event's `type` field. Three of them concern the message as a whole: `message_start`, `message_delta` and `message_stop`. The other three concern one piece of the reply's content, called a content block: `content_block_start`, `content_block_delta` and `content_block_stop`.

Each of the three content block events carries a numeric `index`. Priya therefore writes six cases, and in the three content block cases she reads `index` and uses it as the key for the buffer where she keeps that block.